**`ERR_CONNECTION_RESET` instead of the Claude for Government sign-in page**

*Q: Chrome gives me `ERR_CONNECTION_RESET` where the Claude for Government sign-in page should be. A coworker using Firefox sees "Secure Connection Failed" with `PR_CONNECT_RESET_ERROR`. Same problem? Is it definitely our network?*

A: Both errors mean the same thing: a web filter, firewall, or proxy reset the connection. It isn't necessarily your network, since the reset can come from your agency's side or from the Claude for Government side. The error can replace Claude for Government itself as well as its sign-in page.

Start by trying the address in a different browser on the same computer. If it opens there, check the proxy and DNS settings of the browser that failed.